**Which payment method works for any Claude purchase**

A customer looking for a payment type that Anthropic takes on every kind of Claude purchase has two options: a credit card or a debit card. ACH bank transfers are narrower, since Anthropic offers them for API accounts on monthly invoicing. Choosing an accepted method matters because a transaction attempted with an unsupported one will likely be declined. Both card types are accepted for all purchases.